**Q: I already have my contract showing in the PDF Viewer plugin. I assume running the annotate command doesn't have to open it a second time. Is that right?**

Yes. In the Open step of `/pdf-viewer:annotate`, the collaborative markup command of the PDF Viewer plugin in Anthropic's anthropics/knowledge-work-plugins repository, Claude is given two routes. When the document isn't open yet, Claude is told to open it with the `display_pdf` tool. When the document is already open, Claude is told to use the existing `viewUUID`, the identifier of that open view. Open is the first of the seven steps in the command's default workflow, and it is followed by Understand, in which Claude reads the document's content.